# Reviewer briefing: the two schedules in a data pack

Data packs built under the datapack-builder skill, found in the investment-banking plugin of Anthropic's financial-services GitHub repository, are Excel workbooks meant for investment committee review. The skill requires Claude to document its changes to a company's numbers in two schedules.

**The adjustment schedule** covers normalizations, the changes that turn reported figures into adjusted ones. For every normalization a reviewer should find what was adjusted and the reason, a citation, the dollar impact in each year, an assessment of recurrence risk and the calculation that leads from the reported figure to the adjusted one. Citations vary with the origin of the data: documents are cited by page number, web sources by URL and MCP data by server reference.

**The assumptions schedule** covers scenarios, which are built if projections are included. It lays out revenue growth, margins and capex % for each scenario, gives the rationale for each adjustment, and includes sensitivity analysis on key variables and a comparison to industry benchmarks. Historical forecast accuracy appears if it is available.

Among the scenarios it documents is the Management Case, which presents the company's projections as provided, under a clear "Management Case" label. All management assumptions are extracted, along with growth rates, margin expansion, capital requirements, key drivers and sensitivities. "Hockey stick" inflections that require skepticism are flagged.

The risk-adjusted Base Case departs from management's projections conservatively, according to company-specific risk factors. Its changes are a revenue growth haircut for execution risk and historical forecast accuracy, and margin expansion tempered by industry benchmarks and operating leverage. Three are conditional: more capex if growth depends on it, more working capital if understated, and later synergy realization if applicable, based on integration complexity.